**Briefing: the spend and listing tools in Brightflag's plugin for Claude**

*Who Brightflag says it is.* Brightflag's entry in the Claude plugin marketplace presents the product as an Enterprise Legal Management platform, describes it as intuitive and AI-powered, and says that it empowers corporate legal teams and outside counsel to unlock business growth. These are the company's claims about its own platform.

*What the plugin is for.* Connecting to Brightflag through the plugin lets people work with their matter, vendor and spend data from within Claude. The listing offers an "Add to Claude" link.

*Spend, budgets and rates.* Five of the plugin's tools address money. Three start with `get_`: `get_spend_overview`, `get_spend_configuration` and `get_matter_spend_and_budget`. Two start with `search_`: `search_cost_center_budgets` and `search_timekeeper_rates`. The word "budget" appears in two names, once attached to a matter and once to cost centers, while rates appear only in the timekeeper tool.

*Lists and filter names.* Five listing tools cover organizational and reference data: `list_departments`, `list_entities`, `list_geos`, `list_users` and `list_vendors`. Of these, `list_vendors` matches the vendor data that the plugin's description mentions. Alongside them the plugin provides `resolve_filter_name`, the only one of its tools whose name begins with `resolve_`.